**`backgroundEndsWithFinalResponse` on `BashOutput` (TypeScript Agent SDK)**

`backgroundEndsWithFinalResponse` marks a backgrounded `Bash` command that is owned by a subagent running in the foreground. Such a command ends when that subagent's run ends, and Claude Code sets the field to `true` on its `BashOutput`. Claude Code omits the field when the command survives the turn, as commands started by the main conversation or by background subagents do. It requires Claude Code v2.1.227 or later.

```typescript
type BashOutput = {
  // other fields omitted
  backgroundEndsWithFinalResponse?: true;
};
```